A sports league's operations app will summarize 2,500 stadium vendor agreements with Claude Opus 5.6, and the treasurer wants a dollar figure by Friday. The developer's draft multiplies page counts by a guessed rate.

Measuring a sample gives a better answer, in three steps. First, summarize a few of the league's own agreements through the Claude API. Second, multiply each response's token counts by the model's rates on the Pricing page, which for Claude Opus 5.6 are $4.00 USD per million input tokens and $20.00 USD per million output tokens. Third, average those costs and scale the average to the full set.

```python
# samples: (input tokens, output tokens) recorded from each trial response
costs = [i * 4.00 / 1_000_000 + o * 20.00 / 1_000_000 for i, o in samples]
estimate = sum(costs) / len(costs) * 2500
```

The result is still an estimate, because output length varies by document and from run to run.